**Q: I'm new to this and noticed red-looking ERROR lines about XML in the saved output of the Claude RAG notebook. Did the evaluation crash there?**

It kept going. The recorded end-to-end evaluation in the Claude Cookbook guide "Retrieval augmented generation" (July 2, 2024) occasionally logged a line like this one:

```
ERROR:root:XML parsing error: mismatched tag: line 9, column 182
```

That message appeared as the progress bar reached 19 of 100 questions. The run continued with the next question and soon printed "Processed 20/100 questions. Current Accuracy: 0.7000". A similar error, at line 9, column 2, appeared around question 13. In that run Claude 3 Haiku generated the answers, and Claude 3.5 Sonnet judged them with replies written in XML.